**Why a Claude subscription doesn't cover pull request review**

A Claude subscription can't be used to sign in when pull requests are reviewed in GitHub Actions; the job requires Claude API access or a third-party provider instead. The runner is restricted as well: it has to be Linux, hosted by GitHub, on GitHub.com. These conditions apply to the GitHub Action of the Claude Security plugin for Claude Code, which is the component that runs the plugin's beta pull request review.